**`[Image #N]` links, alt-y yank-pop and plugin search**

`[Image #N]` links became clickable in Claude Code 2.0.73, released December 19, 2025, and opened the attached image in the default viewer. Two other additions came with that version. The alt-y yank-pop shortcut cycled through kill ring history after a ctrl-y yank, the kill ring being the history of cut text. The plugin discover screen gained search filtering, where typing filtered plugins by name, description or marketplace.